A bakery owner with an online shop would like a summary waiting each morning without having to open a chat and ask for it. Her developer assumes that this means building a second assistant just for reports. The anthropics/commerce-agents repository takes a smaller route: a scheduled digest is one headless turn of the same merchant agent that works with operators in their back office. Headless means that the turn runs without a person typing in a chat interface.

The implementation is a single script in the repository:

```
merchant-agent/managed-agents/scheduled-digest/run_morning_digest.py
```

Because the digest is a turn of the existing merchant agent, the developer has no separate reporting agent to design. He can read `run_morning_digest.py` as the starting point for the bakery's morning summary.